When `tres-import-contacts`, a skill in the TRES Finance plugin for Claude Code, finishes an import with failures, it suggests that the user retry by running the skill again with the same file. Contacts that were already imported will just be updated. The skill's reason is that the mutation is idempotent for names, meaning that setting the same name on an address again gives the same result.